Both test organizations exist, one in Claude Enterprise and one in Claude Console, but the primary owner at a ferry operator cannot find any way to join them. The developer waiting on a Claude Compliance API sandbox writes a checklist.

Linking happens in the **Merge organizations** section of the Organization and access page, under **Organization settings** in claude.ai. It is visible only under certain conditions.

Required:
- The organization has a parent organization.
- The organization has a verified domain.

Hidden when:
- The organization is a hybrid deployment.
- The parent organization is enrolled in Centralized Management.

In this case, the company's domain was never verified. The remedy is the **Verify your domain(s)** step of single sign-on (SSO) setup. After completing it, the primary owner returns to the page and links the two organizations under a shared parent.